**How to run the production checklist for a Zoom Team Chat app**

These steps follow the "Quick Prod Checklist" in the team-chat skill of the Zoom plugin, a partner-built Claude plugin in Anthropic's `knowledge-work-plugins` repository. The checklist is in `partner-built/zoom-plugin/skills/team-chat/troubleshooting/deployment-issues.md`. It has four items, two about OAuth (the authorization protocol through which an app obtains access tokens) and two about routing.

1. **Check the token endpoint.** The deployed app should use this address:

   ```
   https://zoom.us/oauth/token
   ```

2. **Check the authorize URL for user OAuth.** The correct value is:

   ```
   https://zoom.us/oauth/authorize
   ```

   Both addresses begin with `https://zoom.us/oauth/` and differ only in the final segment.

3. **Check the UI routes.** The checklist gives two current routes, and the deployment should match them:

   ```
   /team-chat/user-demo
   /team-chat/bot-demo
   ```

4. **Check the reverse proxy.** A reverse proxy is a server that receives incoming requests and passes them to the application behind it. It must forward this path pattern correctly:

   ```
   /team-chat/api/*
   ```

One further check comes from a different part of the same file, its list of reasons an integration works locally but fails in production. If the project is a split setup with more than one file of environment variables, verify that the right one is loaded at runtime. The example given is a project with both `team-chat-api/.env` and `chatbot-api/.env`, where loading the wrong file is a listed cause of production failure.